**Forum question:** Our Claude Managed Agents session generated a few charts overnight. The agent says it saved them, but I have no file IDs. How do I discover them afterward?

**Answer:** If the agent wrote them to `/mnt/session/outputs/`, the Files API can list them. Call the List operation with a `scope_id` filter identifying that session, and include the Managed Agents beta in the request. In the TypeScript SDK:

```ts
const files = await client.beta.files.list({
  scope_id,
  betas: ["managed-agents-2026-04-01"],
});
```

Over raw HTTP, this is `GET /v1/files?scope_id=...`. The filter limits the results to files that this one session wrote to `/mnt/session/outputs/`. Keep the filter in place, because leaving out `scope_id` lists all files uploaded to your account.